**`fqdnGke` and DNS lookups**

`fqdnGke` narrows a sandbox's connections to port 443 on listed hosts, as an egress mode of the `cma-sandboxes` Helm chart on GKE with Dataplane V2. It matters because a prompt-injected agent in a self-hosted Claude Managed Agents (beta) sandbox can send what it reads to any reachable address. The mode leaves a route open, though: data can still exit inside the sandbox's DNS lookups.